**`user.custom_tool_result` in Claude Managed Agents**

`user.custom_tool_result` is the event that answers a custom tool call the agent made, and it is how a human reviewer's decision reaches an idle Claude Managed Agents session. Its `custom_tool_use_id` identifies the call being answered, and its `content` carries the decision as JSON text. The Python function below is called from a review UI after the person decides. It stays identical whether the server learned of the pending work by streaming events or by webhook.

```python
import json

def submit_review(session_id: str, custom_tool_use_id: str, decision: str):
    client.beta.sessions.events.send(
        session_id=session_id,
        events=[{
            "type": "user.custom_tool_result",
            "custom_tool_use_id": custom_tool_use_id,
            "content": [{"type": "text",
                         "text": json.dumps({"human_decision": decision})}],
        }],
    )
```